**One layout for a drafted legal reply and its review notes**

A drafted reply to a legal inquiry can arrive together with its addressee, its subject, its escalation status and its next steps. Five parts in sequence accomplish this: the heading `## Generated Response: [Inquiry Type]`, then `**To**` and `**Subject**` lines, then the body of the reply, then `### Escalation Check`, and last `### Follow-Up Actions`. This is the output format specified by the `/legal-response` skill of Anthropic's Legal Productivity Plugin (anthropics/knowledge-work-plugins on GitHub). The skill assists with legal workflows and does not provide legal advice.